Later sign-ins under a profile of the `ant` CLI for Claude Platform reuse the organization and workspace picked the first time. A developer who needs a different one can sign in under a new profile, or edit the existing profile and then sign in again. The edit is made with `ant profile set`, writing `organization_id` for the organization or `workspace_id` for the workspace. After a workspace edit, the token issued earlier still belongs to the previous workspace until a fresh `ant auth login` under that profile.